`anthropic-version` and `x-api-key` are the two headers listed for Delete file, the Claude API's Compliance API endpoint at `DELETE /v1/compliance/apps/chats/files/{claude_file_id}`. Both take string values. They differ in one respect: `x-api-key` is marked optional, while `anthropic-version` carries no such mark. The endpoint permanently deletes the specified file, and that action cannot be undone.